To see which tools a Python MCP (Model Context Protocol) server offers, a developer using version 1 of the MCP Inspector had to click a button named "List Tools". That click is no longer part of the process in version 2, the version that `mcp dev` currently launches for the Python MCP SDK. The server's tools are simply listed in the Tools tab.